High pull frequency carries a specific risk for a pull-based Claude ticket router, meaning a router whose code asks the support ticket system for the latest tickets on a schedule. When the schedule fires too often, the router might make unnecessary calls to the support ticket system. Lowering the frequency too far has the opposite drawback, because routing might then become overly slow.